Claude Haiku is represented by two versions, Haiku 5.5 and Haiku 4.5, among the models that support Enterprise Frontier Safeguards (EFS) for customer traffic on the Claude API and Claude Models on Google Cloud (Anthropic managed). With EFS, a company's eligible customers have their safety data kept in a bucket that the company or the customer holds. Both Haiku versions are supported in beta on the Messages API. Amazon Bedrock (bedrock-runtime) lists no Haiku model for EFS, and the same is true of Claude Models on Google Cloud (Google managed).